**Q: I keep a lot of notes in Fastmail and I'm curious whether Claude can get at those too. And is there anything else in the tool list beyond mail, calendar and contacts?**

Notes are covered. The Fastmail MCP server, listed in the Claude marketplace for Fastmail customers and accounts, has five note tools: `create_note`, `read_note`, `add_to_note`, `search_notes` and `delete_note`. Apart from those, the server offers `list_identities` and `set_memo`. All seven belong to the server's list of 24 tools. MCP, the standard the server is built on, is open, not tied to any one AI provider, and governs how AI clients talk to external data and tools.